**Porting identity filters and cost descriptions**

Cost line items that Claude's legacy Usage and Cost API labeled with a `description` string are now described by structured dimensions: `model`, `cost_type`, `token_type`, `context_window`, `service_tier`, `inference_geo`, and `speed`, which one request can hold together. Filtering by context window uses a plural name, `context_windows[]` rather than `context_window[]`. Users and service accounts, once handled by `account_ids[]`, `service_account_ids[]`, and grouping on `account_id` or `service_account_id`, become actors in the beta Usage and Cost Analytics API. Pass the same tagged IDs to `actor_ids[]`, group by `actor` or `actor_type`, and read `actor.user_id` or `actor.service_account_id`.